**Q: New to OAuth here. Once my server decides to let Claude Tag in, what should it send back?**

In a Claude Tag authorization server connection, Claude posts an identity token to your token endpoint and expects one of your access tokens in return. To grant access, respond with status `200` and a JSON body with these fields:

* `access_token`: the token Claude will use to call your APIs.
* `token_type`: `Bearer`. It's compared without regard to case, and you may omit it.
* `expires_in`: the token's lifetime in seconds.

```json
{"access_token": "<your access token>", "token_type": "Bearer", "expires_in": 3600}
```

Include `expires_in`. Without it, Claude exchanges a new token on every request to your APIs.